**Our tickets live in ClickUp, though one squad is still on Basecamp. Which issue trackers does Anthropic's product-management plugin cover?**

ClickUp is covered directly. In the product-management plugin from the anthropics/knowledge-work-plugins repository, trackers fall under the `~~project tracker` category, a placeholder for whichever tracker you connect. The plugin includes MCP servers for five of them: Linear, Asana, monday.com, ClickUp and Atlassian (Jira/Confluence). Basecamp is in a different position. It appears, along with Shortcut, as one of the other options for the category, so it is named as an alternative but is not among the included servers. The plugin's CONNECTORS.md says any MCP server in a category works.